A language-school scheduling bot chats with coordinators all term and has no natural breaks. A second tool from the same shop, an escape-room puzzle designer, finishes one room before starting the next, and its maker would like the history boiled down exactly at those boundaries.

Claude Platform supports two kinds of compaction, meaning the replacement of older context with a summary, and the tools differ in which fits. Threshold compaction suits the scheduling bot: the API triggers the summary automatically at a set token count, 150,000 input tokens by default. It is a beta Messages API feature, enabled with a `compact_20260112` edit in `context_management.edits` and the header `compact-2026-01-12`. On-demand compaction suits the puzzle designer, since there the developer decides when the summary is written.